Noor runs a code-review agent on `claude-sonnet-5-6`. When a change touches the gnarly scheduling module, her script stops the review, sends the diff to a different model, and feeds the answer back. She would prefer that the agent ask for that second opinion without her plumbing.

In Claude Managed Agents (beta), the `advisor` member of a `multiagent_20261001` configuration lets the session's primary thread consult a named model mid-turn. It defaults to `{"type": "disabled"}`, meaning the agent has no advisor, so she has to turn it on. An enabled advisor requires its `model`.

```json
{
  "model": "claude-sonnet-5-6",
  "name": "Code reviewer",
  "multiagent": {
    "type": "multiagent_20261001",
    "advisor": {"type": "enabled", "model": "ADVISOR_MODEL_ID"}
  }
}
```

`ADVISOR_MODEL_ID` is a placeholder for the model she chooses. The request is `POST /v1/agents` with the header `anthropic-beta: managed-agents-2026-04-01`.